**Enable** resumes OpenTelemetry export to a disabled Claude API telemetry destination, and **Send test** checks a fix beforehand. The steps in the Claude Console are:

1. Fix the cause.
2. On the OpenTelemetry settings page, with the **Workspace** filter showing **All**, click the destination.
3. Check the fix with **Send test**.
4. Click **Enable**.

Export starts again within about a minute. Until the next delivery, the **Delivery** column can still show **Failing** with the old error.